# Questions and answers: access, IT operations and remediation in the audit-support skill

**What is the audit-support skill?**
It is a skill in the finance plugin of Anthropic's knowledge-work-plugins GitHub repository. It supports SOX 404 compliance work, including classifying control deficiencies, remediating them and testing common control types.

**Does it replace an auditor or a lawyer?**
No. It says that it does not provide audit or legal advice, and that its testing workpapers and assessments should be reviewed by qualified financial professionals.

**Which access controls does it list among IT general controls (ITGCs)?**
It lists approval of new access requests (provisioning), timely removal of terminated users (de-provisioning), and restricted, monitored admin or superuser access (privileged access management). It adds recertification of user access on a defined schedule, password policies for complexity, rotation and lockout, and segregation of duties enforcement that prevents conflicting access.

**Where do backups fit?**
Backups fall under the IT operations group of ITGCs, where backup and recovery procedures mean regular backups and tested restores. That group also holds batch job monitoring and exception handling, monitoring of system availability and performance, incident management and escalation procedures, and disaster recovery planning and testing.

**If one of these controls is deficient, for example because terminated users keep their access, what happens next?**
The skill prescribes the same five elements for every identified deficiency. A root cause analysis establishes why the control failed: a design gap, an execution failure, staffing, training or a system issue. A remediation plan names specific actions, such as redesign, additional training, a system enhancement or an added review. A target completion date and a responsible owner are set. Validation defines how and when the control will be re-tested to confirm that it is effective.